**`end_turn` as a loop condition with async tools**

In a Claude API response, `end_turn` is the `stop_reason` that says Claude's turn is over. It says nothing about work still in progress. With async tools, an application answers a slow custom tool call with a `tool_result` that has `"status": "running"` and delivers the output later. Claude can return `end_turn` with no tool call while such a call is still open. A tool loop that exits there never sends the call's result. The loop should stop only after no async call is running.